A budget for this Claude Platform beta has lines for bucket storage, read and write operations, key operations and applicable network transfer, all invoiced by the company's cloud provider. Because Anthropic's reads and writes originate in Anthropic's own regions, the network transfer line may be influenced by them. No line is needed for a fee to Anthropic, since Enterprise Frontier Safeguards (EFS) itself is provided without one.